**Schema validator rejects Claude completions**

*We validate each chat completion against a strict schema that demands values for seven fields: `id`, `object`, `created`, `model`, `system_fingerprint`, `service_tier` and `logprobs`. Which should stay required for Claude?*

Keep four as required and relax three. When the OpenAI SDK calls the Claude API through Anthropic's compatibility layer, the fields divide this way:

- **Fully supported:** `id`, `object`, `created`, `model`
- **Always empty:** `system_fingerprint`, `service_tier`, `logprobs`

Changing the request won't populate the empty ones. The request fields `logprobs`, `top_logprobs` and `service_tier` are ignored by the compatibility layer, so the validator has to accept empty values for all three response fields.